Ken maintains an open-source library alone in his spare time. He wants automated security review on incoming pull requests, but he has no time to write rules about which warnings to suppress. Will he be flooded with noise if he configures nothing?

With the Claude Code Security Reviewer Action, filtering of false positives (findings that are not real vulnerabilities) happens even without a custom file. When no file is supplied, the action falls back on its default instructions. The documentation describes these defaults as a comprehensive set of exclusions and filtering criteria, tuned to work well for most applications.

In practice, Ken leaves the `false-positive-filtering-instructions` input out of his workflow. He can add that input later, pointing it at a text file of his own criteria, if his project turns out to need them.